Elena ran the script that installs a local test manifest of the Claude Office add-in on her Mac. It finished, she closed the Excel window and opened a workbook again, and nothing new appeared.

The debug command of Anthropic's claude-for-msft-365-install plugin explains that after sideloading, meaning pointing Office at a local manifest, Excel, Word or PowerPoint must be fully quit and reopened. A backgrounded app won't re-read the registry or rescan the folder where the entry was written.

Before reopening, Elena makes sure no process lingers. On macOS she runs:

```bash
pkill -f "Microsoft Excel"
```

On Windows she would check Task Manager first. After the relaunch, the add-in appears under **Insert → My Add-ins**, where she pins it. Windows also shows it on the **Home** tab / **Shared Folder** group.